"How do returns look if growth slows to 25% or 20%?" is the kind of key question that belongs in a request for an investment model. Alongside such questions, the request should spell out the timeline and the deal's numbers: the size of the stake, the multiples at entry and exit, annual recurring revenue, the growth rate and the margin. It should also explain the opportunity itself and what the partners expect to see. Claude Academy recommends this level of specificity when asking Claude to build a financial model.